A product manager at a subscription software company is preparing a pricing review. Her team argues about how many free users can be expected to start paying for a professional AI tool, and how many stay past the first month, so she looks for published examples.

Anthropic's case study on Law&Company offers two numbers for SuperLawyer, the Claude-powered AI legal assistant that Law&Company built for South Korean lawyers. The free-to-paid conversion rate, meaning the share of free users who became paying customers, was 60.2%. Second-month retention was 79.1%. She can add both to her comparison table, labeled as figures reported in Anthropic's customer story about one product serving lawyers in South Korea, where SuperLawyer helps with legal research and document preparation.